Claude for Word gathers its redlines, the tracked changes it makes to a document, into one place. Anthropic's changelog entry of December 16, 2026 gives the purpose: the user reviews the changes and accepts or rejects each one personally. When Claude works through a counterparty's markup in tracked changes mode, the decision on every individual edit stays with the person reviewing the list.